A travel-booking company has an agent that reads hotel web pages and summarizes them. A reviewer asks what would happen if one page contained hidden instructions telling the agent to post its working notes to some outside server. The agent runs on Claude Managed Agents (beta), self-hosted on Kubernetes with the `cma-sandboxes` Helm chart, which gives every session its own pod.

With default settings, the chart's network policies leave the public IPv4 internet open to a sandbox. Three things are blocked: private address ranges, the cloud metadata server, and whatever addresses appear in `egress.clusterCIDRs`. An agent hijacked by such instructions, known as prompt injection, can send what it reads to any address that its sandbox can reach, so a public server is reachable.

Other addresses that must stay off limits belong in the values file:

```yaml
egress:
  clusterCIDRs:
    - 203.0.113.10/32     # your cluster's Kubernetes API endpoint
```